**Your reviewers need something to read**

With Anthropic Human Review permanently off under Enterprise Frontier Safeguards (EFS, beta), the work of reviewing Safety Cases falls to people in your organization. They can do it because Transcripts and Safety Cases are left unsealed and are readable in a bucket you choose. A second Google Cloud Storage bucket isn't required: the one holding Sealed Safety Data (**Sealed Safety Data storage** in the Claude Console, `safeguards_storage` in the Admin API) can serve for both. The choice is made under **Safety Case and Transcript storage**, or with `transcripts_storage` through the API.